"Code execution" is the Claude.ai setting to check when an individual user tries to add the single-cell-rna-qc skill, a quality control skill for single-cell RNA-seq data, and doesn't see skills or the Add option. Search Settings for "Code execution" and make sure it is on. A user on a Team or Enterprise plan should contact their team admin.